`jwks` and `issuer_url` carry the two Google-specific values when you register Google as a federation issuer for Workload Identity Federation on Claude Platform. The URL is `https://accounts.google.com`, and `jwks` is set to discovery mode. Discovery fits because Google publishes its OpenID Connect (OIDC) discovery document publicly. Anthropic's example names the issuer `gcp`:

```json
{
  "name": "gcp",
  "issuer_url": "https://accounts.google.com",
  "jwks": { "type": "discovery" }
}
```